# Design note: what changed for Code sessions in Claude Desktop v6.28899.2

The release of 2026-11-19 loosened some boundaries around Code sessions and tightened others.

**Folders.** `allowedWorkspaceFolders` lists the folders Claude works in. Claude Code's `plans` folder lies outside that list, and the release made an exception for it in local Code sessions: Claude could read plans there, and could write them there while in Plan mode.

**Shell commands.** With `blockReadsOutsideWorkingDirectories` on, Code sessions in the Auto and Bypass permissions modes began asking first for more shell commands. One pattern got no prompt at all and was refused: changing folder and then deleting everything in it.

```bash
cd build && rm -rf *
```

**Proxying.** `egressProxyPacUrl` points to a proxy script, which can answer `DIRECT` for a host. In local Code sessions, tools became able to skip the proxy for the GitHub hosts that got that answer; the key's help names those hosts. A script answering `DIRECT` for all of them also exempted every `github.com` subdomain. Sessions on the Claude API, and sessions managed by a Claude apps gateway, were excluded.

**Auto mode rules.** Administrators gained a new object key, `autoModeRules`. In JSON configuration it sat at `workspace.autoModeRules`:

```json
{
  "workspace": {
    "autoModeRules": {
      "allow": ["<string>"],
      "soft_deny": ["<string>"],
      "hard_deny": ["<string>"],
      "environment": ["<string>"],
      "classifyAllShell": "<boolean>"
    }
  }
}
```

Four of its members were arrays of strings, and `classifyAllShell` was a boolean.